**Exam question with model answer: caching and thinking around cleared reminders**

*Question.* An agent loop on the Claude Messages API uses turn-scoped system messages, which are `role: "system"` messages with `"clear_at": "next_user_message"` (beta, header `mid-conversation-system-clear-at-2026-08-21`). A request to `claude-opus-5-6` has this layout:

| Index | Role | Content |
|---|---|---|
| 0 | user | task |
| 1 | assistant | thinking, one `tool_use` |
| 2 | user | one `tool_result` |
| 3 | system | turn-scoped reminder |
| 4 | assistant | thinking, two `tool_use` blocks |
| 5 | user | two `tool_result` blocks |
| 6 | system | turn-scoped reminder |
| 7 | system | turn-scoped shell status |

(a) Which system messages does the model receive? (b) Why keep `messages[3]`? (c) Where does the explicit cache breakpoint go?

*Model answer.*

(a) The model receives `messages[6]` and then `messages[7]`. It does not receive `messages[3]`, because `messages[5]` is a later user message and has cleared it.

(b) A cleared message stays in the array so that earlier messages do not change. In this layout, keeping index 3 means the conversation leading up to the thinking block in `messages[4]` is the same as when that turn was produced. Two benefits follow from an unchanged history. The prompt cache keeps matching, and on models with preserved thinking the later thinking blocks stay valid. On those models, dropping or editing the cleared message makes later thinking blocks fail the prefix check, and the request can get a 400 error.

(c) `"cache_control": {"type": "ephemeral"}` goes on the second `tool_result` block in `messages[5]`, the last block of the user message that precedes the closing system messages. It does not go on the blocks of `messages[6]` or `messages[7]`, since a cleared message is never part of a cache key.